Letting a small team get a business plan without paying for five seats was the purpose Anthropic gave for a seat change it announced on July 16, 2026. A group of two people, for example, previously had to buy five seats to meet the minimum. Anthropic lowered that minimum from five to two for new purchases of the Claude Team plan, so the same pair can order two seats.